Preparing for a renewal call might always follow one routine: get the account from Salesforce, check recent Zendesk tickets, skim the last three Gong calls, and drop a briefing in a Google Doc. A customer success lead using Claude Cowork with no plugin describes those steps on each occasion. A single slash command plus the account name can run them all instead:

```
/prep-renewal Acme Corp
```

The connectors are already wired up, the format is already defined, and the briefing lands in the right folder. The command belongs to "Renewal prep", a hypothetical plugin in Anthropic's Claude Cowork product guide.